**Troubleshooting: unexpected status codes when attaching or detaching a Claude Tag Bundle**

This entry covers the Claude Tag API, which is in beta and open to Claude Enterprise organizations only. Attaching a Bundle creates a Bundle target, the record of one Bundle attached to one Slack channel or Slack workspace. Detaching removes that attachment.

*A second attach returned `200`, and no new target appeared.* This is the expected result. A Bundle can be attached to a particular channel or workspace no more than once, so a repeated attach answers with the Bundle target that already exists.

*A second detach returned `404`.* Repeats aren't symmetrical. Attach succeeds on a repeat, but detach returns `404` when you send it again.

*Attach or detach returned `400`.* Check for an on-call setup. Both requests are refused with `400` in two situations: when the Bundle is the on-call Bundle, and when an on-call setup manages the Slack channel or workspace in the request.

*The channel's settings look the same after the attach.* Neither attaching nor detaching modifies the settings of the channel or workspace. The Bundle's instructions won't show up there either. They never appear in a channel's or workspace's settings, even when you read what applies in a channel.

*After a detach and a new attach, the target has its old ID.* Nothing failed. The same Bundle and the same channel or workspace always have the same target ID. The ID is opaque and differs from the Slack channel's or workspace's own ID, so a Slack ID can't stand in for it.